A product that answers some users through Messages API requests and others through Managed Agents sessions needs tracing for both paths to track latency across its traffic. That calls for a platform where each of the two APIs has OpenTelemetry support with no limit on models. The Claude API is such a platform: the Messages API is "Available" on all models, and so is Managed Agents. Claude Platform on AWS and Claude Models on Google Cloud (Anthropic managed) have the same two entries.